**Help thread: "My Compose stack ignores the egress gateway"**

**Tomasz wrote:** We run self-hosted Claude Managed Agents on Docker Compose, with a sandbox image we built ourselves. I want `cma-egress`, the proxy from the release archive that stands between sandboxes and the internet. I edited `.env`, but the gateway's Compose file doesn't seem to load. My plan is to put an `egress` section in `compose.config.yaml` and allow `*.github.com`.

**Aiko replied:** Check your shell first. If it defines `COMPOSE_FILE`, that variable overrides the one in `.env`, so unset it. Then confirm that the `.env` in the directory holding `docker-compose.yml` has both lines. These commands add them and start the stack:

```bash
echo 'CMA_EGRESS__ALLOWED_HOSTNAMES=api.github.com' >> .env
echo 'COMPOSE_FILE=docker-compose.yml:docker-compose.egress.yml' >> .env
docker compose up --build -d
```

The second line loads the gateway's Compose file. If you use another Compose file as well, add it to that same line.

Drop the idea of an `egress` section in `compose.config.yaml`. `docker-compose.egress.yml` already sets the server's other `egress` settings, and the hosts belong in `CMA_EGRESS__ALLOWED_HOSTNAMES`, separated by commas.

**Tomasz wrote:** And the wildcard?

**Aiko replied:** Wildcards aren't allowed, so write out each exact public hostname. The gateway connects only to hosts in the server's `egress.allowed_hostnames` setting, and with the gateway on, your sandboxes have no other way to the internet. Go through what your agents' commands download and list every one of those hosts.

One more item applies because the image is your own: it has to start the worker through `cma-with-egress`.